# Pre-launch checklist: retention and tool choice when adopting a newer Claude model

Two checks catch 400 errors on the Claude API before a new model goes live. One concerns account settings, and the other concerns how the request asks for tools.

**1. Data retention**

Zero data retention (ZDR) is a setting of an organization or workspace. Compare the current setting with the chosen model.

- Fable 5/5.1/5.2 and Mythos 5/5.1/5.2 need 30-day retention. Under ZDR or any shorter period, all requests fail with `400 invalid_request_error`, however correct the body is. Only express authorization from Anthropic permits ZDR.
- Claude Opus 5.6 fails the same way unless Anthropic has authorized the organization to run it with ZDR. Cloud platform users may need to enable 30-day retention.
- Claude Opus 5.5 and Claude Sonnet 5.6 carry no such condition.

The message to recognize is "In order to access this model, your organization or workspace must have data retention enabled." It points to configuration, so editing the payload will not clear it.

**2. Forced tool use**

Search the code for `tool_choice` set to `{type: "any"}` or `{type: "tool", name: ...}`. Claude Fable 5.2 and 5.1, Claude Mythos 5.2 and 5.1, Claude Opus 5.6 and 5.5, and Claude Sonnet 5.6 and 5.5 all return:

```
tool_choice: type "tool" and "any" are not supported for this model.
```

Include `count_tokens` calls and Batches jobs in the search, because they fail likewise. Change the setting as shown and state in the prompt which tool to call:

```json
{"tool_choice": {"type": "auto"}}
```

Adding `strict: true` gives schema-valid tool arguments. Structured outputs are the other supported replacement.